Plugin and skill suggestions in chat were added for third-party (3P) deployments in Claude Desktop v1.37937.0, dated 2026-08-25. The suggested items are drawn from the organization's own library of plugins and skills, and they appear in chat. The addition was listed among the 3P notes of that release.